Before recommending a new integration to his firm, a knowledge manager needs to tell the partners what kinds of work it handles and where its limits are. He has been asked about Harvey's integration with Claude.

According to Harvey's listing in the Claude marketplace, the integration runs through the Harvey MCP server, and that server supports three kinds of request. The first is general legal inquiries. The second is analysis over Vault projects. The third is research questions, and this one carries a condition: the listing says research questions are supported "for select knowledge sources", not for every source. In his note to the partners, he keeps that qualifier attached to research. He can point to the matching tools by name: Ask Harvey, Ask Harvey About Vault Project, and Ask Harvey With Knowledge Source.